**Questions and answers for developers new to Claude in Rust**

These answers apply to the Anthropic Rust SDK, the async `anthropic` crate for the Claude API, which is in beta. Several of them mention Cargo features, the optional parts of a crate that a project enables by name.

*Can I call the Admin API from Rust?*
Yes. Support for the Admin API arrives with the `admin` feature:

```bash
cargo add anthropic --features admin
```

*I want to use structured outputs. Do I have to write the JSON schema by hand when I already have a Rust type?*
No. Turn on `schemars`, and the SDK gains JSON schemas that are derived from your own types, intended for structured outputs.

*I know of `admin`, `schemars`, `opentelemetry-0_33`, `test-util`, `native-tls` and the cloud features `bedrock`, `aws`, `vertex`, `google-cloud` and `foundry`. Is that everything?*
It is not. More features exist, and https://docs.rs/anthropic is the place to find them.

*Which version of the Claude API do my calls use?*
An API version applies to every request that reaches the Claude API. The version of the Rust SDK described here sends `2026-10-21`. That date identifies the API version and is a different thing from the crate's own version number.

*Where do I go when something looks like a bug, or when I have an idea for the SDK?*
Open an issue in the GitHub repository `anthropics/anthropic-sdk-rust`, at https://github.com/anthropics/anthropic-sdk-rust/issues. The same tracker accepts plain questions as well as bug reports and suggestions.